When building with the Zoom Video SDK for Unity, four parts of the API are singled out for attention. These are the delegate/event interfaces for participant and media state, the audio/video helper wrappers, the session context/init params, and the core SDK wrapper classes. The list comes from the partner-built Zoom plugin for Claude in the anthropics/knowledge-work-plugins repository, where the Video SDK skill records it under "API areas to focus on" in its Unity Reference Map.